**Q: Zoom classic scope for reading divisions and who's in them?**

Use `division:read:admin`. The classic OAuth scopes reference in the Zoom plugin for Claude (the file `classic-scopes.md` in Anthropic's knowledge-work-plugins repository) lists it under the Zoom User category with the description "View divisions". Three APIs are associated with it:

- List divisions
- Get a division
- List division members

Between them, these let an app enumerate divisions, fetch a single one and see its members. Creating, updating, assigning or deleting a division is not covered by `division:read:admin`; the reference maps those APIs to the other Zoom User scope, the one described as "View and manage divisions".